**Q: Am I right that the litigation-legal statement-of-facts chronology leaves out privilege-flagged entries unless I explicitly ask for them?**

Yes, when `privilege_posture == B-mixed`. In that posture, the statement-of-facts (SoF) variant of the chronology skill in Anthropic's claude-for-legal litigation-legal plugin excludes 🔒-flagged and 🔒-review entries by default. The skill's reason is that the SoF variant is intended for eventual external use, such as briefs, disclosures or negotiating with a counterparty, and those entries don't belong there until counsel confirms their privilege status. To include them anyway, the user must give an explicit `--include-flagged` acknowledgment. That acknowledgment is captured in the output header as a permanent record.